Pickers in an orchard ask a handheld assistant things like which bin takes bruised apples. It runs on Claude Sonnet 5.5 (`claude-sonnet-5-5`), and the developer wants the reply to begin without a round of reasoning first. Adding "don't think" to the prompt felt like a workaround.

The Messages API has a setting for this. Claude Sonnet 5.5 uses adaptive thinking when `thinking` is omitted, and the `between_tools` type turns off up-front thinking, meaning the thinking that comes ahead of the response:

```json
{
  "model": "claude-sonnet-5-5",
  "max_tokens": 1024,
  "thinking": {"type": "between_tools"},
  "output_config": {"effort": "medium"},
  "messages": [{"role": "user", "content": "Which bin takes bruised apples?"}]
}
```

Two conditions apply. Effort has to be `high` or below, which means `low`, `medium`, or `high`. The `thinking` object holds only `type`, so fields such as `display` stay out. The `disabled` type is no substitute: this model answers it with a 400 error.